**Q: How do I make a new project in Claude Cowork, and am I stuck with my choices if I pick the wrong folder?**

Click **Projects** in the sidebar, then **New project**, and choose a starting option. The options are starting from scratch, from an existing folder on your computer, or from an existing project you've built up in conversations with Claude. Pick whichever makes the setup easiest for you. A wrong folder isn't permanent: the project's working folder, its instructions and its connectors can all be changed at any time. If you point the project at the wrong location today, you can switch the working folder later.